**Q: An older tutorial tells me to put my structured output format in `output_format`. That's still the right field in the Anthropic TypeScript SDK, isn't it?**

That advice predates a migration. The Anthropic TypeScript SDK first supported structured outputs as a beta, in version 0.69.0 on 2025-11-14. Version 0.72.0, released on 2026-01-29, added Structured Outputs in the Messages API and migrated to sending the message format in `output_config` rather than `output_format`.

The field name is a useful clue to an example's age: `output_format` reflects the approach before 0.72.0, and `output_config` reflects the approach that 0.72.0 moved to. Check which SDK version your project has installed, since versions before 0.69.0 predate structured outputs support altogether.